**Q: How do we keep lawyers from trying Claude Cowork once and never opening it again?**

Have your champions use pre-configured plugins so they get value in the first session. That is the tip from the adoption roadmap in Anthropic's guide "Claude for the legal industry." Its reasoning is that a lawyer who opens Claude Cowork, Anthropic's desktop application, without knowing what to do or what the desired outcome is will be unlikely to open it again. The roadmap contrasts this with a lawyer who opens Cowork and types:

```
/nda-triage
```

If that lawyer gets a clean redline in ninety seconds, the roadmap says, they are more likely to return.